At a two-person startup, Noor never set up any branch rules. She split her review instructions into a root file, an included `review-security.md`, and a separate file under `services/billing/`. Reviews follow the root file but ignore the other two.

Her branch setup explains it. When the default branch isn't protected and the pull request's base branch has neither a classic protection rule nor a ruleset, Code Review reads only the root `REVIEW.md`, taken from the default branch. Subdirectory files aren't read, and the line `@review-security.md` stays as plain text. If the pull request changes the file that the line names, the line is left out.

Noor protects her default branch with a classic rule or a qualifying ruleset. Code Review then reads the root file, the files it includes, and most subdirectory `REVIEW.md` files for those pull requests.